**Writing numbers, switches and choices for Claude Desktop on 3P**

An administrator who needs the value 3600 in a profile or registry policy writes the decimal string `"3600"`, and a fractional value such as 0.85 becomes `"0.85"`. These cover the integer and number types of Claude Desktop on third-party (3P). An on/off setting, typed boolean, accepts `"true"` or `"false"` as well as `1` or `0`. Ordinary text like `vertex` is the string type. A word picked from a fixed list, for example `gateway`, is the enum type, and it must be one of the values the key's reference entry lists.